In a plant-care app, a gardener chats in text for ten turns and then uploads a photo of a spotted leaf. That turn fails with a 404 and `thread_not_found`, though the last reply arrived seconds ago.

The app uses message threads, a beta of the Claude Messages API (header `message-threads-2026-08-12`) that stores the conversation so continue requests send only new messages. This error can occur when those messages add something the stored conversation can't take. The first image in a previously image-free conversation is one example. With async tools, a `tool_result` block with `status: "running"`, or a later `tool_result` for such a call, can cause it too.

The app should replay the full conversation, new messages included, in a create request. Async tool results can go along, since a create request accepts every result that a request without `thread` accepts. Such a block in a later request can raise the error again.